A Messages API agent on Claude Mythos 5 that needs thinking between tool calls finds it on plain Amazon Bedrock and not on the other Bedrock platform. Seven models reverse that picture for interleaved thinking. Claude Sonnet 4.6 and 5.6, Claude Opus 4.6 and 5.6, Claude Mythos 5.2 and Claude Fable 5.2 are absent from plain Amazon Bedrock, as is Claude Opus 4.5, a beta limited to the deprecated extended thinking. Those seven are listed on Amazon Bedrock (bedrock-runtime).